The state of **Allow API keys to perform sensitive actions** is worth confirming rather than assuming. This Claude Console setting lets API keys perform sensitive Admin API actions, which are blocked for all key types by default. In some organizations, Anthropic turned it on so that existing scripts would keep working. Open the Security page at https://platform.claude.com/settings/security to see whether yours is one of them. Because a leaked key can perform sensitive actions while the setting is on, turn it off once no tool or job needs it.